**List Bundles (Claude Tag, beta Organization API)**

List Bundles, an endpoint of Anthropic's beta Organization API, lists the organization's Claude Tag Bundles. A Bundle is an object that can hold Plugins, GitHub repositories, credentials and domains.

```
GET /v1/organizations/claude_tag/bundles
```

Results are ordered newest first by `created_at`. A Bundle that Claude Tag manages for itself is not listed.